**Design note: evidence for the reviewer, limits for the analyzer**

The Claude API eval hill-climbing workflow repeats a loop of running an eval, reading failures and changing the app. Two setup decisions, made before the first round, control who sees what.

**Reviewers see the real artifacts.** When the app handles screenshots from computer use, input PDFs or images, generated plots, SVG or HTML, or files the model wrote, a human checking a case needs the thing itself. With the full report viewer this happens in the Transcripts tab, where ready-made slots wait for the eval runner to populate them. Without it, the reviewer opens the file from its referenced path.

**The analyzer sees only part of the prompt set.** The analyzer is the reader that studies transcripts between rounds and proposes the next change. It is built to repair the particular cases in front of it, so a score on those cases reflects overfitting. The number reported to the user has to come from cases that the analyzer never opened.

**The split is sized to the eval.** Case count determines the structure, and the guideline is to take the lightest one that yields a held-out number worth trusting. The default has two parts: train, whose transcripts the analyzer reads, and test, which is scored every round and stays unread. An eval of about 150 cases or more can optionally add a validation slice for picking the winner and hold test back until the end. A small set is not split, and its per-round scores are labelled directional.